A finance dashboard for a contract-review product estimates Claude API spending with one hard-coded discount for reused prompt text. After the team added a second model, the estimates stopped matching the invoices.

In Claude's prompt caching, the price of a cache read, meaning input served from a stored prefix, varies by model. As a multiple of the base input price:

| Models | Cache read price |
|---|---|
| Claude Fable 5.2, Claude Fable 5.1, Claude Mythos 5.2, Claude Mythos 5.1 | 0.025× |
| Claude Opus 5.6, Claude Opus 5.5, Claude Sonnet 5.6, Claude Sonnet 5.5 | 0.05× |
| Other models | 0.1× |

A fixed 0.1× figure overstates read costs fourfold on Claude Fable 5.2 and twofold on Claude Sonnet 5.6. The dashboard should look up the multiplier for whichever model served the request and apply it to `cache_read_input_tokens`.